**Q: Reading the EFS setup file for S3, I see `kms:ViaService` attached to two actions. What is that condition doing?**

It forces use of the key to go through Amazon S3. In customer-owned storage on Amazon S3 for Enterprise Frontier Safeguards (EFS, in beta), `kms:GenerateDataKey` and `kms:Decrypt` carry the `kms:ViaService` condition, set to Amazon S3 in your bucket's region. A role can therefore encrypt and decrypt with the key only through Amazon S3. It can't do so by calling AWS KMS itself.

A second limit sits alongside that one. Each KMS permission that the setup's roles hold applies only to the KMS key that the setup file creates for your bucket, not to other keys.